**Built-in guardrails for computer use**

Computer use in the Claude Code CLI (macOS 14 or later, public beta on Team and Enterprise) has five guardrails that need no configuration:

- **Per-app approval**: Claude controls only apps approved in the current session.
- **Sentinel warnings**: apps granting shell, filesystem, or system settings access are flagged before approval.
- **Terminal excluded from screenshots**: on-screen prompts in your session can't feed back into the model.
- **Escape**: `Esc` in the terminal stops Claude.
- **Lock file**: one session controls the machine at a time.

They reduce risk, but computer use still runs on your actual desktop, unlike the sandboxed Bash tool.